**A mentoring conversation about an issue-triage agent (Claude Managed Agents, beta)**

*Priya has built an agent that mounts a GitHub repository, reads issues through an MCP server, and changes records through the same server. Tomas reviews it.*

**Tomas:** Who can write the text this agent reads?

**Priya:** Anyone can file an issue, and outside contributors write parts of the repository.

**Tomas:** Then both are untrusted input, meaning text someone outside your team can author. MCP server results and repository files belong in that category, alongside webpages, search results, tickets, emails, uploads, relayed end-user messages and custom tool results carrying outside text.

**Priya:** What can that text actually do?

**Tomas:** It can tell the agent to use a powerful tool it holds. That covers `bash`, `write`, `edit`, `web_fetch`, `web_search`, MCP or custom tools that write or send data, and anything using a credential. Your record-changing MCP tools qualify.

**Priya:** How do I contain them?

**Tomas:** Enable just the ones the agent needs. Put `always_ask`, the policy that holds a call for approval, on a writing MCP tool when its changes can't be undone, or when text in a tool result shouldn't suffice to trigger it.

**Priya:** And the mount?

**Tomas:** With `read` enabled, skills under `.claude/skills` load as agent instructions and nobody reviews them on the way in. If you don't trust the repository, don't mount it.

**Priya:** Is approval my only design option?

**Tomas:** It is one of three. You can split reading from acting in one multiagent session, where a lead agent assigns tasks to a fetcher that reads the web and a writer that changes files or records. You can also give the agent one narrow custom tool, with your application running it, checking its input and holding the credential.